Keys get a choice of HTTP header on Claude Platform's Admin API, the interface for managing an organization's members, workspaces, invites and API keys in code. The placement for each credential is:

| Credential | Header |
| --- | --- |
| Console Admin API key (`sk-ant-admin...`) | `x-api-key` or `authorization: Bearer` |
| Organization-scoped personal key or service account key | `x-api-key` or `authorization: Bearer` |
| Access token with the `org:admin` scope | `authorization: Bearer` |

A client that must handle keys and tokens alike can put every one of them in `authorization: Bearer`.